**Q: If I disable `cc-plugin-diff`, do I lose `/diff` in Claude Code?**

You keep the command. `cc-plugin-diff` is a built-in mod, which means a plugin shipped with Claude Code whose handlers run inside it. In interactive terminal sessions, it takes over `/diff` and draws the command's pane. Once you disable it, `/diff` stays available and Claude Code's built-in version of the command answers instead.

To turn it off, run `/plugin`, search for `cc-plugin-diff` on the **Built-in** tab, and disable it. Before v2.1.333, it's on the **Installed** tab. If you want to see how the pane is built, its source is public under `mods/diff` in the Claude Code repository.